**Q: Statute cites in the legal-clinic plugin's IL bands file: unverified by default, correct?**

Correct. The file `legal-clinic/references/plausibility-bands/IL.md`, which lists typical deadline ranges for Anthropic's Claude for Law School Clinics plugin, states that every citation in it is `[model knowledge — verify]` unless it has been replaced. Two kinds of replacement remove that status: a source retrieved through a connector, or a source provided by the clinic's supervisor. A citation such as 735 ILCS 5/13-202 for the personal injury statute of limitations, or FRCP 4(m) for federal service of process, should be treated as needing verification until one of those replacements has been made.